Send the full history, thinking blocks and all, when a Claude conversation continues somewhere new, for example on Microsoft Foundry after starting on the Claude API, or under a different account. Users of the Claude Agent SDK or Claude Code should know that a 403 error can occur if the conversation came from another organization. The full-history guidance matches the guidance for changing models, because preserved thinking, the feature that determines which earlier reasoning a supported Claude model can use, handles account and platform moves like a model switch.